Beta headers added for an earlier Claude model can outlive their purpose once code targets a newer one. If the target model has no need for `fine-grained-tool-streaming-2025-05-14`, the header is removed, and the same goes for others such as `interleaved-thinking-2025-05-14` and `effort-2025-11-24`. Deleting headers that the target doesn't require is called beta header cleanup, and the `claude-api` Agent Skill does it during `/claude-api migrate`.